**We're about to standardize on one Claude model for our agents. Would picking an older, more established model get us a stable, non-beta version of the workers Anthropic ships for self-hosted sandboxes?**

Model choice doesn't change that. The prebuilt self-hosted workers for Claude Managed Agents carry beta status on every model, so Claude Opus 4.6 and Claude Opus 5.6 are in the same position. A worker here means the process on your infrastructure that claims sessions from a queue and runs their tool calls, either the `ant` CLI worker or the worker in the Python, TypeScript and Go SDKs. Select your model on other grounds, and plan for a beta feature that requires the `managed-agents-2026-04-01` header.